# Worked example: the first call of an upload in a Python MCP server for Claude

Tools on a Claude connector can receive a user's file through the experimental MCP extension File Uploads and Downloads, which may have breaking changes. The code below was run with the Python SDK `mcp` 2.3.0 and uses the low-level `Server`. You supply `list_tools`, `create_target`, `second_call`, `AUTH` and `TOKEN_VERIFIER`.

```python
from mcp.server.lowlevel import Server
from mcp.server.transport_security import TransportSecuritySettings

FILES = "io.modelcontextprotocol/files"

server = Server("example", on_list_tools=list_tools, on_call_tool=call_tool)
server.extensions[FILES] = {"upload": {}}
app = server.streamable_http_app(
    json_response=True,
    transport_security=TransportSecuritySettings(allowed_hosts=["mcp.example.com"]),
    auth=AUTH,
    token_verifier=TOKEN_VERIFIER,
)
```

Both `AUTH` and `TOKEN_VERIFIER` must stay. If they are dropped, a call with no token reaches the tool.

Inside `call_tool(ctx, params)`, the server first learns what the call declares:

```python
meta = (ctx.protocol_version >= "2026-07-28" and ctx.meta) or {}
caps = meta.get("io.modelcontextprotocol/clientCapabilities") or {}
settings = (caps.get("extensions") or {}).get(FILES) or {}
declared = {} if "revision" in settings else settings
can_upload = isinstance(declared.get("upload"), dict)
```

A call from an older MCP revision, or one whose settings hold a `"revision"` key that this server doesn't know, counts as declaring neither uploads nor downloads. The last line tests the type because the value of `"upload"` is `{}`, and an empty dictionary is false in Python.

When `params.request_state is None`, the call is the first of the upload, and the server tells Claude where to send the file:

```python
file = params.arguments["file"]
url, request_state = await create_target(params, ctx)
target = {
    "fileId": file["id"],
    "url": url,
    "headers": {"Content-Type": file["mimeType"]},
    "credentials": "omit",
}
return {
    "resultType": "input_required",
    "requestState": request_state,
    "_meta": {FILES: {"uploads": [target]}},
}
```

Before that, a first call whose file includes `data` gets a `complete` result with `isError: True`. A call that carries `request_state` is passed to `second_call`.